`admit`, `policy <file>` and `start` are three of the calls that `on-work.sh` makes to the program named in `ON_WORK_HOOK`, the per-session policy hook of the anthropics/claude-quickstarts NVIDIA OpenShell demo. `admit` runs before anything is created and receives the session token on stdin. A non-zero exit refuses the session, and any `key=value` lines it prints become extra sandbox labels, passed to later calls in `ON_WORK_LABELS`. `policy <file>` writes a new sandbox's policy to `<file>` in place of filling in `policy.yaml`, and a non-zero exit means no sandbox is created. `start` runs just before the worker starts and refuses by exiting non-zero.